**We don't call the Claude API directly. Everything goes through a gateway that tweaks requests depending on the model. Anything to watch for with Claude Opus 5.6?**

Yes. When a framework or gateway adapts requests according to the model ID, verify that the release you run recognizes `claude-opus-5-6`. An unaware release can fail in two ways. It might refuse the ID itself. Or it might pass the ID along while adding settings that Claude Opus 5.6 rejects.

The second case is harder to spot, because the offending setting may not appear in your own code. For example, requests to Claude Opus 5.6 must omit `temperature`, `top_p` and `top_k`, so a gateway that inserts one of them can cause a 400 error.